**Q: I've validated our customer-managed key through the Admin API while connecting the EFS bucket. Attach it next, right?**

Not in this step. When a platform connects its bucket for Enterprise Frontier Safeguards (EFS) on Claude Platform through the Admin API (step 3 of the setup), it follows the customer-owned storage steps with two specific settings:

- **Registering the bucket:** send no user profile ID.
- **Creating and validating the key:** stop before the attach step.

Your key is therefore where it should be for now, created and validated but unattached. Stopping matters because attaching a customer-managed key is permanent. The key itself is optional, so a platform that doesn't use one only needs to follow the bucket setting.